The Robin (Workplace) integration, which links Claude to the Robin workplace platform, lets a user book a desk through Claude. The booking can be for the user, or for a colleague on the condition that the user has delegate permission. Once the booking exists, the user can ask Claude to extend it, shorten it, move it or cancel it.